Content first, role second was the positional order of `with()` on `MessageParam` before the Claude API PHP SDK adopted API version `2026-10-21`. A leftover call in that order fails when it runs, and the failure depends on the arguments. A list as `content`, or an enum case as `role`, leads to a `TypeError`. Two strings, as below, lead to an error that PHPStan does not warn about, `UnhandledMatchError`.

```php
MessageParam::with('Hello, Claude', 'user');
```